How should a museum-ticketing team divide its test conversations before letting a tool rewrite prompts? Their worry is that the tool will read every case and then grade itself on those same cases.

Anthropic's two searches with the Claude API skill's `hillclimb` command, which tests configuration changes against an evaluation set, offer a layout to copy. Run on September 6, 2026 on tau2-bench retail, they split the 114 tasks in half: 57 search tasks, and 57 held-out tasks that the search never read. Reported held-out scores come from that second half.

The number of runs behind each score differed. Starting points and the confirmed configuration were the mean of three held-out runs. Kept steps were judged on only two runs, and other candidates on one or two. The searches covered earlier models, Claude Opus 5 and Claude Sonnet 5. The ticketing team should label each score with its run count.